**I'm an engineering director and honestly haven't shipped production code in years. Will I be lost in the Claude Agent SDK workshop?**

You're the intended audience. The anthropics/agent-sdk-workshop materials are aimed at technical leaders at VP or Director level who know LLMs and can work in a terminal but may not have written production code lately.

Nobody writes code during the session. The Python pieces of the Claude Agent SDK, such as `@tool` decorators and `AgentDefinition` objects, are already written, and you read them in the repo without authoring them. Your work is making decisions: which toggle to flip, which tool category to pick, and what prompt to write. The working loop is flip, run, observe, and there's no write-and-debug cycle.